**Confirming that an existing agent really waits for approval**

One update isn't the end of the job when a deployed agent must start pausing for a person. In Claude Managed Agents, which is in beta on Amazon Bedrock, read the agent first to see its toolset and `configs` entries. Send an update that sets the approval policy on the toolset and on entries with other policies, then read the result back and fix any entry still showing something else. Because both writes replace `tools`, resend whatever you want kept. The value to set throughout is `{"type": "always_ask"}`.